`first-frame-not-camera-motion.md` is a reference file in the QuickDesign skill, part of the anthropics/claude-plugins-community repository on GitHub. It covers prompts for multi-segment videos made with Seedance R2V, the reference-to-video mode that the QuickDesign CLI offers for Seedance 2.0. The file's rule is that each segment's prompt should describe the starting framing or composition, such as wide, medium, close or over-shoulder. A prompt should not describe a camera-motion arc like a slow zoom-in, a pull-back or a static hold.